A bootcamp instructor has students who paste API keys straight into their code and then commit them. She is looking for a short checklist that appears when a student edits a risky file, and she wants to know what it would say.

The hookify plugin, found in the GitHub repository anthropics/claude-plugins-official, has an example rule called `warn-sensitive-files` whose warning message is headed "Sensitive file detected". The full message reads:

```markdown
🔐 **Sensitive file detected**

You're editing a file that may contain sensitive data:
- Ensure credentials are not hardcoded
- Use environment variables for secrets
- Verify this file is in .gitignore
- Consider using a secrets manager
```

Three of the four items are direct instructions: keep credentials from being hardcoded, put secrets in environment variables, and check that .gitignore lists the file. The fourth is softer and asks the reader only to consider a secrets manager.